**Q: I work with JSON Schema daily, so I planned an elicitation form with a nested address object and an array of line items. MCP takes full JSON Schema there, right?**

It accepts only a restricted subset. In the 2026-07-28 Model Context Protocol (MCP) specification, the `requestedSchema` of a form mode elicitation request, where a server asks a user for structured data through the client, is limited to a flat object. Its properties can be strings, numbers, booleans or enums, and the only array properties allowed are multi-select enums.

Both your nested address object and your array of line items fall outside those limits. Complex nested structures, other arrays and other advanced JSON Schema features are intentionally unsupported, to simplify the client user experience. The address parts can become separate top-level string properties.